**Questions and answers: identity, setup and account tools in the Revolut X plugin**

*Who makes the Revolut X plugin, and what is its developer tier?*
Revolut LTD. makes the plugin, which appears in the Claude marketplace under the name Revolut X. Its developer tier is "Verified".

*What does "Verified" mean here?*
In the Claude marketplace, a verified plugin is one whose developer has had its identity verified by Anthropic. The Revolut X plugin carries this tier.

*Which tools handle getting set up and authenticated?*
Six tools in the Revolut X plugin relate to setup and authentication. Three begin with `get_`: `get_instructions`, `get_trading_setup` and `get_cli_install_command`. The other three are `generate_keypair`, `configure_api_key` and `check_auth_status`.

*Which tool relates to balances?*
The plugin lists `get_balances`, which matches its stated purpose of letting users check balances on Revolut X by asking Claude in natural language.

*Which tools relate to orders?*
Four tools in the Revolut X plugin are named for orders. `get_active_orders` and `get_historical_orders` separate active orders from historical ones, `get_order_fills` is named for order fills, and `get_order_by_id` is named for retrieving an order by its ID. With `get_balances`, these form a set of five account and order tools.

*How does someone add the plugin?*
The Revolut X page in the Claude marketplace has an "Add to Claude" link, which opens in a new tab.